Enabling or disabling the misuse scan for skills and plugins in Claude Enterprise is limited to Owners, Primary Owners, and people whose custom role has **Libraries** set to **Can manage**. They open **Organization settings**, go to **Policy**, and change one switch, bearing in mind that blocked items become usable when it's off. The switch reads **Plugin security scanning** where **Policy** has a page of its own, and **Skill and plugin security scanning** otherwise.